Customers who buy Claude through a reseller get technical support from that partner, with Anthropic backing it. To give those customers confidence in the partner's ability, Anthropic lets the partner's employees develop Claude expertise and become certified through Anthropic Partner Academy. Anthropic lists these two features, under the names structured support and certification, as parts of the reseller program for the Claude Partner Network.